**Design note: operating a self-hosted environment from the `ant` CLI**

*Scope.* This note covers the Anthropic CLI (`ant`) commands that drive and monitor the work queue of a self-hosted environment, plus a rule for debug logs.

*Commands.* Two groups serve that queue. `ant beta:worker` has the actions `poll` and `run`, and `ant beta:environments:work` has `stats` and `stop`. Both fit the CLI's general form, `ant <resource>[:<subresource>] <action> [flags]`, with `work` attached to `environments` by a colon. Both also sit under `beta:`, the prefix for beta resources, so the CLI supplies the `anthropic-beta` header. Operators look up flags from the tool itself:

```sh
ant beta:worker poll --help
ant beta:worker run --help
ant beta:environments:work stats --help
ant beta:environments:work stop --help
```

*Debug logging.* The global `--debug` flag sends HTTP requests and responses to stderr. We turn it on while investigating a problem, and someone reviews the output before it is shared, because redaction is narrow:

| Part of the traffic | Treatment under `--debug` |
|---|---|
| `Authorization`, `X-Api-Key`, `Cookie` and a few other request headers | Redacted |
| Remaining request headers, such as a token in `ANTHROPIC_CUSTOM_HEADERS` | Printed in full |
| Request and response bodies, including prompts, uploaded files and vault secrets | Printed in full |
| Response headers | Printed in full |

The redaction list is fixed, so a secret placed in a body or a custom header will be visible in the log.